An accountant receives a quarterly tax figure that a florist client prepared with Claude. Before relying on it, she needs to know which adjustments have been made and which are still hers to make.

The output should tell her. The tax-season-organizer skill in Anthropic's small-business plugin instructs Claude to list the estimate's exclusions in every output, not only when asked, and to flag them so the accountant applies them. The reason it gives is that these items can meaningfully reduce the final number.

The list covers state and local income taxes, the qualified business income (QBI) deduction, home office and vehicle deductions, depreciation / Section 179, retirement contributions such as a SEP-IRA or Solo 401k, the self-employed health insurance deduction, and prior-year net operating loss carryforward.